**Code review: an OCSF mapper for attestation activities**

This Python fragment converts `org_security_control_attestation_updated` activities, a Security posture activity type in Anthropic's Compliance API, to the Open Cybersecurity Schema Framework (OCSF) 1.6.0. An attestation is a person's statement about a security control.

```python
event["status_id"] = 1 if activity["status"] == "completed" else 2
event["severity_id"] = 4 if activity["action"] == "lapsed" else 1
event["entity"] = {"uid": activity["control"]}
```

**Line 1: remove it.** An attestation is not the outcome of a check, so its `status` must not become `status_id` or any pass or fail value. The value belongs, untouched, in `entity.data.status`.

**Line 2: make it constant.** Every mapped Security posture event gets `severity_id` `1` (Informational). If a lapse deserves attention, set that priority in the detection rule that raises the alert.

**Line 3: incomplete.** Using `control` for `entity.uid` is right, but the entity also needs its two type constants and the attestation's end date from `review_date`. The prior value, `previous_status`, goes under `unmapped`.

**Missing: the raw action.** Both `changed` and `renewed` map to `activity_id` `3`, so the original `action` has to be kept in `unmapped.action`.

The revision follows, for an activity with `control` and `action` set and an event that already has an `unmapped` object:

```python
event["severity_id"] = 1
event["entity"] = {
    "type_id": 99,  # Other
    "type": "Security control attestation",
    "uid": activity["control"],
}
data = {key: activity[key] for key in ("status", "review_date")
        if activity.get(key) is not None}
if data:
    event["entity"]["data"] = data
event["unmapped"]["action"] = activity["action"]
if activity.get("previous_status") is not None:
    event["unmapped"]["previous_status"] = activity["previous_status"]
```